**Q: We filed a breakdown diagnosis for the press that seized, so it should drop off the morning-plant-pulse lockout list now, shouldn't it?**

No, a diagnosis never takes a machine off that list. In the morning-plant-pulse skill of Claude for Manufacturing, a machine comes off the lockout list once it reports good output two or more days later. A machine with no output rows comes off after 7 days, or after 30 days while another record shows it down, unless the stop or order is still open. An open repair order or open stop that says "seized" in the newest export keeps the machine on the list.